When an engineer at an elevator manufacturer moves to another division, the transfer script is meant to withdraw the Claude add-ons she built and handed to her old teammates.

The Plugins API for Claude Enterprise organizations calls those handoffs shares. It can report them but cannot change them, so the script can produce a list for the owner and nothing more. `GET /v1/organizations/plugins/{plugin_id}/shares` returns the list, given an Enterprise Admin API key with the `read:plugins` scope.

Two responses need separate handling. Shares exist only on member-owned plugins, so asking about an organization-owned plugin returns `404`; access to such a plugin is described by its installation settings instead. A member-owned plugin that its owner never shared returns an empty list. An empty page counts as the full list only when its `next_page` is `null`.